**Q: New to this. Where do I set env vars and install steps for Claude Code when it runs in the cloud? And can I control what it reaches on the network?**

All three settings live in the cloud environment. In Claude Code, a cloud environment is a saved configuration that controls network access, environment variables and setup scripts, and every cloud session runs in one. If you don't have an environment yet, onboarding can create one named **Default** with **Limited** network access. When writing the setup script for your install steps, keep an eye on its duration, because it's cached only when it finishes in roughly five minutes.